**Is there a quick way to catch up on several Slack channels at once with the Slack plugin in Anthropic's knowledge-work-plugins repo?**

Yes. The partner-built Slack plugin in the GitHub repository anthropics/knowledge-work-plugins includes a command called channel-digest, defined in the file `partner-built/slack/commands/channel-digest.md`. Its description reads "Get a digest of recent activity across multiple Slack channels." You give it a list of channel names, and the command instructs Claude to look up each channel, read its recent messages, summarize them and combine the summaries into a single digest with one block per channel. The plugin itself connects Claude Code or Cursor IDE to a Slack workspace through the Slack MCP server, and the workspace admin must have approved MCP integration.